**"Failed to retrieve grid point data"**

In the weather server from the Model Context Protocol (MCP) "Build an MCP server" tutorial, the error "Failed to retrieve grid point data" usually has one of three causes: the coordinates are outside the US, the National Weather Service (NWS) API is having issues, or your requests are being rate limited. To fix it, verify that you are using US coordinates, add a small delay between requests, and check the NWS API status page.